The close-month skill in Anthropic's Small Business plugin describes the connectors it names as "the tested paths, not a wall." When an owner wants the month-end flow to use a tool that isn't connected or listed, the skill tells Claude to offer `build-connector`. That route checks the connector directory first and otherwise connects through Zapier. It never hand-builds against a raw API.